**Q: I write a lot of shell pipelines. How do I get just IDs out of an `ant` CLI list call in a form that `xargs` can consume?**

Add `--transform id --raw-output` to the list command. On a list endpoint, that pair emits bare IDs, one on each line: `--transform id` selects the `id` field, and `--raw-output` drops the quotes. The `ant` CLI is built to compose with standard shell tooling, so utilities such as `head` and `xargs` work on this output directly. For example, this yields the first ID from your list of Claude Managed Agents agents:

```bash
ant beta:agents list --transform id --raw-output | head -1
```